Organization webhook endpoints in the Claude API are in beta and are not available to organizations with HIPAA readiness enabled. The restriction covers the Delete Organization Webhook Endpoint method, `DELETE /v1/organizations/webhooks/{webhook_endpoint_id}`. Other organizations can use the feature once Anthropic has turned it on for them, provided that every request includes the beta header `anthropic-beta: webhooks-2026-10-07`; otherwise requests return `404`.